**Capabilities page: URL media is its own setting**

**Capabilities** is the Claude Console page at https://platform.claude.com/settings/capabilities. One of its entries, **Allow images and PDFs by URL**, decides whether images and PDFs with a `url` source are accepted for the organization. Web search, web fetch, and the MCP connector do not share that entry. Each of those three features is listed with a separate setting on the same page.